**Q: My search tool returns big raw blobs. Is there a point in the SDK's automatic tool loop where I can trim them or mark them for caching before Claude reads them?**

There is, depending on your language. The tool runner, a beta helper in the Claude SDKs that executes tools and feeds their output back to Claude, lets you change a tool result before it is sent. People do this for two reasons: to transform the output, as you want, or to attach metadata such as `cache_control`, which turns on prompt caching for that result.

Python exposes the results through `runner.generate_tool_call_response()` and TypeScript through `runner.generateToolResponse()`. The C# runner does not currently support modifying tool results at all. Go sits in between: its runner has no hook for the outer `tool_result` block, though the handler can set `cache_control` on the inner content blocks it returns.